An internal auditor asks Wen, a DevOps lead, to list which of Claude Code's self-started processes pass through the company's required startup script, including those that come back after a crash. Wen has set `CLAUDE_CODE_PROCESS_WRAPPER`, the variable that points Claude Code v2.1.208 or later at a corporate launcher.

With the variable set, Claude Code starts these processes through the launcher:

* The background service that `claude agents` and background sessions start on demand.
* The terminal host and the Claude Code session inside every agent view row, including the warm standby sessions that the service keeps ready.
* Sessions that the service respawns after an update or a crash.
* The relaunch that Claude Code performs of itself to finish installing an update, including agent view's restart-for-update action.

From v2.1.210, Remote Control sessions and split-pane teammate sessions join the list. None of this applies on Windows, which ignores the variable.